"We already have Okta, so is there anything to switch on first?" The question comes from a developer at a florist network, whose order-note interpreter should call the Claude API using the machine identity that Okta gives it.

One Okta feature has to be in place: API Access Management must be enabled in the Okta organization. The reason is a chain of dependencies. Workload Identity Federation lets a workload exchange an Okta-signed JSON Web Token (JWT) with Anthropic for a short-lived access token. That JWT must come from an Okta custom authorization server, a category that includes the `default` server, because external parties cannot validate tokens from the org authorization server. Custom authorization servers, in turn, require API Access Management.

The developer asks the Okta administrator to confirm the feature is enabled before setting up the audience, scope and access policy on the server.